After writing four add-ons for game developers, a hobbyist programmer wants to publish them as a browsable collection and asks what infrastructure that takes. In Claude Code, such a collection is a plugin marketplace, a curated set from which other developers discover and install plugins. According to Anthropic, all a host needs is a git repository, a GitHub repository, or a URL, together with one properly formatted file:

```
.claude-plugin/marketplace.json
```

Any of the three hosting options will do, so a GitHub repository is enough for him once it contains that file. Anthropic points to its documentation for the details. Other developers then add his marketplace with a command of the form `/plugin marketplace add user-or-org/repo-name`.